A PDF without fillable fields can be only partly readable by structure extraction: most fields are detected, yet a circular checkbox or an unusual form control goes missing. Round checkboxes slip through because only square rectangles are detected as checkboxes. For this situation, where extraction works for most fields but not all of them, the pdf skill in Anthropic's anthropics/skills repository has a dedicated method that adds visual analysis for the missed elements. The skill's FORMS.md guide calls it "Hybrid Approach: Structure + Visual".